**`session.status_terminated`: the unconditional exit**

`session.status_terminated` is the Claude Managed Agents stream event after which a Python client always stops reading, with no further field to check. Its counterpart, `session.status_idle`, is conditional. The loop breaks on it only when `event.stop_reason.type` differs from `"requires_action"`, because that stop reason means the session is waiting on the client and streaming should continue. In the Anthropic Python SDK, these events come from `client.beta.sessions.events.stream` in the beta namespace.

```python
for event in stream:
    if event.type == "session.status_terminated":
        break
    elif event.type == "session.status_idle":
        if event.stop_reason.type != "requires_action":
            break
```